Six kinds of extra terms can be attached to material added to a GPL-covered work, when the copyright holders of that material authorize them. A contributor may set warranty disclaimers or liability limits that differ from sections 15 and 16, require that reasonable legal notices or author attributions be preserved, forbid misrepresenting origin or require marking of modified versions, limit publicity use of licensors' or authors' names, decline to grant trademark rights, or require anyone conveying the material with contractual assumptions of liability to indemnify its licensors and authors. The list is in section 7 of the GNU General Public License v3.0, which anthropics/skills reproduces for FFmpeg 7.0.2.